**Ugh, I waited for a 30,000-request batch to finish, and only then found out I'd malformed the parameters. How do I catch that sooner next time?**

That timing is how the Message Batches API works. It validates the `params` object of each request asynchronously, and it returns validation errors once processing of the entire batch has ended. You won't see them at the moment you submit.

The fix is to test before you batch. Since `params` holds standard Messages API parameters, take a representative request and send it to the regular Messages API first to confirm that the shape is right. If your code builds several kinds of request, try one of each. Also check for parameters that batches reject, such as `stream: true`, `speed` and `fallbacks`.